**Download targets: no `GET`, or a `GET` that fails**

A download target is the URL and related details that an MCP tool returns so that Claude can fetch a file, as part of experimental file transfers. If storage receives no `GET` for it, check the URL's host against the file transfer requirements, and check that Claude Code isn't in plan mode. Also compare the target with the rules for targets, and an `include` target with its own rules. If the `GET` arrives and the download fails, compare the status, size, digest, and `ETag` that storage sends with what Claude expects.